**Q: We paired a couple of Slack workspaces with Claude Tag individually and now want to pair the whole Enterprise Grid. I figure I have to disconnect those first so they don't conflict. Correct?**

No, leave them connected. Workspaces you've already paired stay paired and keep their Claude data while you pair the Grid. The Grid-wide code, which begins with `enterprise_`, pairs every workspace in the Grid that isn't already paired on its own, so it works alongside your individual pairings. When the Grid pairing succeeds, the Grid appears in the **Connected workspaces** list on the **Slack** page, with **Enterprise Grid** and **Active** in the **Status** column.